**`client.join` error handling in Component View**

`client.join` is awaited in the Component View of the Zoom Meeting SDK for Web, so a failed join is caught with try/catch. On the caught object, `error.reason` contains the error code and `error.message` contains the description. The pattern from the Zoom plugin in Anthropic's knowledge-work-plugins repository compares the reason with a string such as `'WRONG_MEETING_PASSWORD'`:

```javascript
try {
  await client.join({
    // ... options
  });
} catch (error) {
  console.error('Join failed:', error);
  
  // error.reason contains error code
  // error.message contains description
  
  if (error.reason === 'WRONG_MEETING_PASSWORD') {
    alert('Incorrect password');
  }
}
```